The manager of a rural clinic has an Excel file of patient counts and no internet, and wants to see the numbers as charts. The International Rescue Committee (IRC) solved this in its Burkina Faso pilot with an HTML dashboard built with Claude.

Kristy Crabtree of the IRC described it to Anthropic as "a super light file" that she can send to a facility manager. The manager takes the Excel file from the local facility and drags and drops it in, with no connectivity needed. That mattered because many of these settings lack connectivity, so a dashboard requiring the internet wasn't possible. Crabtree added that creating an HTML dashboard would normally have required engineers and been costly, and the IRC "just wouldn't have gone down that road."